**Q: We're a brand-new clinic, and honestly we haven't written a handbook or an intake form yet. Does the legal-clinic setup offer any help with that?**

It does. When the professor has uploaded no handbook or intake form, the `cold-start-interview` skill of the legal-clinic plugin in anthropics/claude-for-legal tells Claude to make an offer at the end of Part 5, the practice-area templates step. The offer is to draft a starter clinic handbook and intake form from answers already captured in the interview: supervision style, practice areas and jurisdiction. The scripted wording begins, "Want me to draft a starter clinic handbook and intake form from what you told me?" The result is meant to come in a format the professor can edit and share with next semester's cohort.